**Q: I'm new to Zoom chatbots. Where do slash commands for Team Chat actually get set up, and what happens when someone uses one?**

The slash-commands example in the team-chat skill of the Zoom plugin covers this. The Zoom plugin is a partner-built Claude plugin in Anthropic's knowledge-work-plugins GitHub repository, meant for planning, building and debugging Zoom integrations. According to the example, slash commands for the Chatbot API are configured on the Zoom Marketplace app. Once configured, they trigger webhook events, meaning Zoom sends an event to your app's webhook when a user runs the command in Team Chat. The command's definition therefore lives in the Marketplace app, while your webhook handles each use of it.